Marisol maintains a small inventory app for her family's hardware store and works on it in Claude Code a few evenings a week. Each time she sits down, she has to explain the project again from the start, and she wants something that holds on to earlier conversations for her.

Remember, a plugin listed on the Claude marketplace, is built for that gap. Its listing describes it as "Continuous memory for Claude Code." It works on the conversations themselves: it extracts them, summarizes them and compresses them into tiered daily logs, meaning logs kept at several levels, from daily buffers through 7-day "recent" files to older "archive" files. Once Marisol installs Remember, her sessions are saved into those logs automatically, and relevant memory is loaded when she starts the next session.